**Which multi-agent setups can I configure when updating an agent on Bedrock, and how do I switch it off again?**

Only one type is available. The `multiagent` parameter of the Claude Managed Agents Update Agent endpoint holds the multiagent orchestration configuration, and Amazon Bedrock (beta) supports just the `coordinator` type. A request that uses any other type fails with a 400 error.

When you send `multiagent`, it fully replaces the agent's existing orchestration configuration. If you omit it, the current configuration stays as it is. To turn it off, clear the field with null in the body of `POST /anthropic/v1/agents/{agent_id}`:

```json
{"multiagent": null}
```